To cache prompts for Claude Mythos 5.2 or Claude Fable 5.2 on Amazon Bedrock, set explicit cache breakpoints in the request. The automatic form of caching is unavailable to them, because no Bedrock endpoint other than `bedrock-runtime` hosts these models, and that endpoint rejects the automatic form with status 400. The field that triggers the rejection is `cache_control` placed at the top level, so code ported from the first-party Claude API should have it removed.